**New to Claude Code here. My company enforces sandboxing, but a command I typed myself after `!` seemed to ignore it. Is something broken?**

Probably not, since that matches how Claude Code works. Bash sandboxing has the operating system limit where Claude's shell commands can write and which websites and servers they can reach. Commands that you, the developer, type after `!` are treated differently: in most sessions they run unsandboxed. As a result, they can fall outside the file, host, and credential limits in your organization's sandboxing policy. Note the qualifier "most sessions", which means it isn't true of every session. If you want to see the sandbox at work, ask Claude to run the command instead of typing it after `!`.